Planning a plant-care app for balcony gardeners, an engineer sketches two separate request modules: one for the production servers, which carry AWS roles, and one for quick experiments with a pasted secret. She expects each way of proving identity to need its own address and its own payload.

One module is enough. Claude Platform on AWS, where Anthropic operates Claude and AWS supplies authentication and billing, supports two authentication methods that share a single base URL and a single request format. The primary method is AWS IAM with Signature Version 4 (SigV4) request signing, in which requests are signed with AWS credentials. The alternative is an API key generated in the AWS Console. Her servers can sign requests with SigV4 while her experiments use a key, and both send the same request bodies to the same address.